**The `read_manual` tool handler**

`read_manual` is a tool handler in the Python dispatcher of the Claude Cookbook's Cost Optimization example. It passes the `section` argument to the helper `_manual_section`, which returns one part of a long Markdown manual. A query matches either by number, such as `'6'` or `'5.2'`, or by a keyword in the heading's title. If nothing matches, the result is `No matching section. Contents:` followed by the manual's top-level headings. The handler exists in the dispatcher, but `read_manual` is not among the agent's initial 12 tool definitions.

```python
if name == "read_manual":
    return _manual_section(args.get("section", ""))
```